A chief financial officer sees a value for her company printed beneath a table of past industry deals. She asks the banker where the number came from and how it should be described on the slide.

The number is an implied valuation. According to `slide-templates.md`, the content mapping reference in the pitch-deck skill of the Pitch Agent plugin in Anthropic's anthropics/financial-services GitHub repository, a transaction comparables slide obtains it by applying the transaction multiples to the subject company's metrics. Those multiples are EV/Revenue and EV/EBITDA, each calculated as enterprise value (EV) divided by the metric. Her company's own metrics are therefore among the data the slide needs.

On the description, the reference includes this verification question: "Is implied valuation clearly labeled as illustrative?" The banker's draft has no such label, so he adds the word illustrative to the figure's heading.